A summary requested on a worker thread may finish between turns or only after the final turn, and a Claude Python SDK program covers both cases. Before sending each turn, it tests the `Future` named `pending` without waiting. Once the turns are over, it waits for whatever is left, then saves or continues the conversation with the summary in place.

```python
# top of each turn
if pending is not None and pending.done():
    swap_in(history, pending.result(), sent)
    pending = None

# after the loop
if pending is not None:
    swap_in(history, pending.result(), sent)
executor.shutdown()
```

`swap_in` substitutes the summary for the `sent` messages that it covers. These two checks complete background compaction (beta).